`option.WithHTTPClient()` is the Go Anthropic SDK's way to replace the HTTP client that sends requests to Claude. Java does the same job with `ClientOptions.builder().httpClient()`. PHP passes the replacement under the `transporter` key of `requestOptions`:

```php
requestOptions: ['transporter' => $httpClient]
```

Here `$httpClient` holds your custom client. In all three languages, the replacement is supplied when the SDK client is created. It doesn't bypass middleware, the interceptor code that runs before a request is sent and after the response returns.